**Confirming fast mode after routing Claude Code through a gateway**

Organizations that rely on fast mode have an extra step when they verify an LLM gateway rollout for Claude Code: finding out whether fast mode gets reported as unavailable or disabled. The step applies only if the organization uses fast mode. It follows the streaming test and the first message sent from a developer machine, and the command for it is `/fast`.